Luis, a quoting coordinator, sent questions to a hydraulics customer and closed his session. The reply may take days. He looks in his workspace for the half-finished request and finds nothing there.

That is by design in Anthropic's claude-for-manufacturing plugin. Chain 1, the RFQ-to-quote chain, waits days for a customer, so the intake form itself, the structured record of the request, is the state between sessions. The intake form contract has it saved on the private Open work page under this name:

```
inquiries/<customer-slug>-<rfq_reference>.intake.txt
```

For Example Hydraulics and reference EH-RFQ-0912, the file is `inquiries/example-hydraulics-EH-RFQ-0912.intake.txt`. The form is never saved in the workspace or the export folder, so the Open work page is where Luis should look.